An administrator deploying Claude Enterprise defines groups before granting products or capping spend, since those settings are attached to groups. That dependency puts the decision called Structure & Identity at the start of the plan. Who gets which product and connector is Access, how customizations are built and shared is Governance, and ceilings and caps are Spend. Retention, telemetry and adoption reporting belong to Visibility, which looks across everything else. Together these make up the five connected decisions of a Claude Enterprise rollout.